Using AI effectively in software development takes thoughtful set-up and prompting, active supervision, validation, and human judgment, and this holds especially when the work is high-stakes. AI acts as a constant collaborator in that arrangement. This is the position Anthropic takes in its 2026 Agentic Coding Trends Report, which calls the transformation "fundamentally collaborative."